`enable_zoom` is a parameter from earlier versions of Claude's computer use tool, and a `computer_toolset_20260801` entry doesn't accept it: a Claude API request that includes it returns an `invalid_request_error`. In the toolset, `zoom` is one of the member tools, the individual actions that Claude can call, and it is enabled by default. Turning it off is done through the `configs` parameter:

```json
{
  "type": "computer_toolset_20260801",
  "configs": {
    "zoom": { "enabled": false }
  }
}
```